**How do I turn off retries in the Anthropic Python SDK? Also, can one call get more than the rest?**

Both are handled by the `max_retries` option, which defaults to 2. Pass it to the `Anthropic` constructor to set the value for every request that the client makes. A value of 0 switches retries off. To give a single call its own number, go through `with_options()`:

```python
from anthropic import Anthropic

# No retries for any request by default
client = Anthropic(max_retries=0)

# Up to five retries for this request
client.with_options(max_retries=5).messages.create(
    max_tokens=1024,
    messages=[{"role": "user", "content": "Name three rivers."}],
    model="claude-opus-5-6",
)
```

In this example, the one request may be retried five times, while other calls made directly on `client` are attempted once.